A career counselor at a community college is helping a student who has just finished a welding certificate. The student wants to see open positions, learn what each employer asks for, and leave with addresses he can open at home.

The Indeed integration for Claude, listed in the Claude marketplace on claude.com, covers those three needs. It lets Claude search and retrieve job listings, access detailed job descriptions and requirements, and provide direct job links to users. After adding it through the listing's "Add to Claude" link, the counselor could ask Claude to find welding jobs, then ask for the description and requirements of a promising one to compare against the certificate. Finally, the counselor could ask for the direct link to that job so the student can follow it later.